Wen writes onboarding material for a development team and keeps pasting paragraphs of Claude Code documentation into her TypeScript agent's prompts by hand. She would like the agent to look things up itself.

The Claude Code documentation is available as a Model Context Protocol (MCP) server, meaning a service that supplies tools to an agent, reachable over HTTP. With the TypeScript Claude Agent SDK, she adds it under `mcpServers` with `type: "http"` and its URL, permits all of its tools with a wildcard in `allowedTools`, and prints the result message once it reports success:

```typescript
import { query } from "@anthropic-ai/claude-agent-sdk";

for await (const message of query({
  prompt: "Use the docs MCP server to explain what hooks are in Claude Code",
  options: {
    mcpServers: {
      "claude-code-docs": {
        type: "http",
        url: "https://code.claude.com/docs/mcp"
      }
    },
    allowedTools: ["mcp__claude-code-docs__*"]
  }
})) {
  if (message.type === "result" && message.subtype === "success") {
    console.log(message.result);
  }
}
```

The agent connects, searches for hooks, and returns what it found.